The ai-governance-legal cold-start interview, which sets up this plugin from Anthropic's claude-for-legal repository, tailors its questions for organizations with a hierarchy. Users at midsize and large firms are asked about their approval chain, their billing thresholds and who signs off above them. In-house users are asked about their escalation matrix, who the GC or CLO is, and when something goes to the business. Both groups get the escalation chain questions as currently designed, in Part 4 of the interview.